**The prompt says "run the linter," but nothing runs**

A developer at a translation agency writes instructions telling an agent to lint subtitle-free text bundles and fix them, yet the agent only describes what it would do. The agent was created with no built-in tools listed.

In Claude Managed Agents (beta, header `managed-agents-2026-04-01`), the agent configuration determines which tools are available. Adding the built-in toolset to the `tools` array gives the agent shell and file tools:

```json
{ "type": "agent_toolset_20260401" }
```

Once that entry is present, an agent on a supported model such as `claude-opus-5-6` can use the built-in tools autonomously within a session, which is the stateful resource where the agent works on its task. The agency's code doesn't have to call `bash` or `edit` on Claude's behalf. On Amazon Bedrock, the toolset lacks web fetch and web search.